**Q: I'm implementing model selection in an MCP client. A server gave me several hints plus numeric priorities. Which takes precedence?**

Under Model Context Protocol (MCP) version 2026-07-28, order matters first. When `ModelPreferences.hints` in a `sampling/createMessage` request lists multiple hints, the client MUST evaluate them in order and take the first match. With `[{"name": "claude-3-sonnet"}, {"name": "claude"}]`, you try `claude-3-sonnet` before `claude`.

Between hints and numbers, the client SHOULD prioritize hints over `costPriority`, `speedPriority` and `intelligencePriority`. The numbers are still useful, because the client MAY apply them to select from ambiguous matches, such as a hint that fits several models. The preferences as a whole stay advisory, and a client MAY ignore them. `ModelPreferences` is deprecated as of protocol version 2026-07-28 (SEP-2577) and remains in the specification for at least twelve months.